A build check for a ski resort's lift-maintenance agent turns red whenever the tool-server address in the agent definition differs by even one character from the address saved with its login. Today it blocks a release over `HTTPS://Tools.Example.com:443/mcp/` versus `https://tools.example.com/mcp`.

The check is stricter than Claude Managed Agents. Logins for MCP (Model Context Protocol) servers are stored in a vault, each keyed by `mcp_server_url`, and the comparison with the server's `url` is normalized rather than byte-exact. The scheme and host are lowercased, and default ports and trailing slashes are stripped. Both addresses above reduce to the same value, so the token is injected.

The developer can apply the same normalization inside the check. It should keep failing on a different path, a different subdomain or a non-default port, since those break the match and leave the connection attempt unauthenticated.